Seeing how President Trump's popularity has moved requires time-series data, that is, measurements taken at successive points in time. One plugin in the Claude marketplace says in its listing that it analyses trends where such data are available, and that it returns the latest figures from The Economist's Trump tracker. It is called The Economist - Graphs.